Samir supports the engineers at a retail chain and is drafting a runbook for the day when switching on the company's bucket with the Claude API is rejected as HTTP status 400. The call in question is Activate External Storage, a beta method that verifies pending External Storage (a bucket in the organization's own cloud account) and makes it available. Six of its error codes come with status 400:

- `grant_required`
- `invalid_storage_arn`
- `organization_not_eligible`
- `provider_not_allowed`
- `storage_verification_failed`
- `user_profile_not_found`

Each one is the value of `error.details.error_code` in the response body, so the runbook should tell engineers to copy that field. It should also note that the method can return the Claude API's general HTTP errors, which means these six are not its only possible failures.